**Success is logged even though nothing moved**

Priya builds a sales dashboard that renders inside Claude conversations. Her "enlarge" button logs success every time, even when the dashboard stays where it is. She assumed that a refusal would throw an error.

Her dashboard is an MCP App, and each rendered instance of its UI in Claude is a view. When a view calls `app.requestDisplayMode`, the MCP Apps SDK sends a `ui/request-display-mode` request, and the call resolves with the mode that Claude set. It also resolves when Claude refuses, so a `catch` block never sees a refusal. Priya has to compare the returned `mode` with the mode she requested, inside the click handler of her TypeScript view script:

```ts
expandButton.addEventListener("click", async () => {
  const { mode } = await app.requestDisplayMode({ mode: "fullscreen" });
  if (mode !== "fullscreen") {
    console.log(`Refused, the mode is still ${mode}`);
  }
});
```